Amara builds a market-research assistant in which Claude searches, gets the result back, fetches a page, gets that back, and repeats. Every result makes a trip through the API and lands in the conversation, though she only wants the findings.

Programmatic tool calling (PTC) on the Messages API changes that pattern. Claude writes Python in a `code_execution` sandbox and calls `web_search` and `web_fetch` from inside that code, instead of calling them directly and round-tripping each result. Only the code's printed summary returns to the conversation.

To set it up as the June 25, 2026 Claude Cookbook agentic search harness does, Amara lists `code_execution_20260521` as the only directly callable tool. She then adds `"allowed_callers": ["code_execution_20260521"]` and `"response_inclusion": "excluded"` to the search and fetch tools. Her API key needs access to all three server tools.